Setup, architecture and code are the three jobs that Lovable takes over from the person building an app or website. What the person supplies is an account, in plain language, of what they want built. This division of work is described in Lovable's Claude Marketplace listing, which gives its purpose to the user in these words: "so you can focus on your vision."